### `user.message` goes out on an already open stream

`user.message` is the client event that starts a turn in a Claude Managed Agents session. A Python client that streams events and handles custom tools sends it second: the stream from `client.beta.sessions.events.stream(session.id)` is opened beforehand, so it is live at the moment the message is posted. A stream can still fail or end before the turn is over, which calls for reconnecting.

```python
with client.beta.sessions.events.stream(session.id) as stream:
    client.beta.sessions.events.send(
        session.id,
        events=[{"type": "user.message", "content": [{"type": "text", "text": "..."}]}],
    )
    for event in stream:
        ...
```